`max_tokens` and `service_tier` have different scopes in server-side fallback, the Claude API beta enabled by `fallbacks`. The token limit caps one attempt's output only, so a stream's total can exceed it. The request's `service_tier` is used by every attempt. With Resumable Messages, the fallback model begins the interrupted text over again, except that no fallback runs at all on a request that resumes after `max_tokens` or the server timeout.